**Substitutions and `error: true` in plugin eval MCP mocks**

`{{input.<field>}}` in the body of an MCP mock file inserts that field from the tool call's input. `{{file:fixtures/{input.<field>}.json}}` inserts the contents of a fixture file stored beside the mock. In the frontmatter, `error: true` makes the body come back as a tool error. A mock file is the Markdown stand-in for one MCP tool used by `claude plugin eval` in Claude Code v2.1.269 or later.

```markdown
---
error: true
---

Could not create issue: {{input.title}}
```